A prompt that keeps producing a surprising answer is easier to fix once Claude's line of reasoning can be read. A Messages API request to `claude-opus-5-6` with `thinking={"type": "adaptive"}` returns a thinking block that has a signature and an empty `thinking` string. One extra key in the `thinking` object puts a readable summary there, which also suits apps that show reasoning to their users. The key is `display` with the value `"summarized"`, shown here in Python:

```python
thinking={"type": "adaptive", "display": "summarized"}
```